Seven skills divide up the email work in one Claude marketplace plugin, covering design, editing, review, copywriting and Poptin preparation. In alphabetical order they are `design-email`, `design-lifecycle-email`, `design-promo-email`, `edit-email-html`, `prepare-poptin-campaign`, `qa-email-html` and `write-email-copy`. All seven ship together in the plugin called Email Design & Copy - Automations.app.